`retries_exhausted` calls for two client steps in Claude Managed Agents. When it appears as `stop_reason.type` on `session.status_idle`, the failure is terminal, so the client first leaves the stream loop. It then calls `sessions.retrieve()` to read the error state. In TypeScript:

```ts
for await (const event of stream) {
  if (event.type === 'session.status_terminated') break
  if (event.type === 'session.status_idle' && event.stop_reason.type !== 'requires_action') break
}
// after retries_exhausted:
const s = await client.beta.sessions.retrieve(session.id)
```